Tome's AI sales assistant draws on two kinds of input. The first is data pulled from a company's own sales and marketing stack. The second is external material such as financial filings, websites and news. According to Anthropic's case study of Tome, Claude analyzes this combined information to produce strategic insights about a target account.